Four skills cover the steps of shopping for a gadget in one Claude marketplace plugin: find-gadgets for finding products, filter-gadgets for narrowing them, compare-gadgets for setting them side by side, and share-gadgets for making a list to pass on. Alongside them sits a connector to thegadgetflow.com, named Gadgetflow. Together these five items are what the Gadget Flow plugin for Claude includes.